A new hire on a data team, Aisha, notices that the assistant in their Slack channel sometimes answers right away, sometimes opens a thread and often does nothing. She asks whether there is a pattern.

There is. Since Anthropic's update of August 13, 2026, Claude Tag, the product that adds Claude to Slack, uses context across the channel to make one of four moves:

- **Reply inline**, when the answer is short, verifiable and something the channel doesn't already know.
- **Start deeper work in a thread**, when a message deserves real time.
- **Route the message to work it has in flight**, when the message adds to a workstream Claude already has open.
- **Say nothing**, when nothing is called for.

These four options replaced the single yes-or-no call that a lightweight classifier used to make on each message separately.